# Review notes on a 1M-context rollout plan for Claude Desktop

**Plan item: "Code sessions on `bedrock/us.anthropic.claude-opus-5` will fill 1M tokens before compacting."**

That isn't the default. A Code session compacts (summarizes the conversation and continues from the summary) at an auto-compact window that Anthropic tunes for each model. This ID contains the name of a current model with a native 1M window, so expect compaction near 400K tokens. Scheduled tasks and certain other sessions compact at a larger size. Devices running Claude Desktop earlier than 18.19841.1 differ: their Code sessions on such models compact near the assumed context window.

**Plan item: "Push a new managed settings file to lift the 400K point."**

The mechanism is a `modelSettings` entry in Claude Code managed settings, one for each model version, on every device. Be careful with delivery. New managed settings can replace Claude Desktop's policy, and that includes the sandbox, so use the procedure for adding a key to Claude Code managed settings.

**Plan item: "Set `prefer1m` on the model in the Claude apps gateway policy."**

This won't work. A Claude apps gateway rejects `inferenceModels` as part of the policy's `desktop` block, which leaves no place to set `prefer1m` or `behavesAs` on a model. Its separate "Extended context in Claude Desktop" guidance applies.

**Plan item: "After declaring the 1M window on our LLM gateway, consider it done."**

Add a check. Start a fresh session on the 1M window and confirm from the gateway's logs that requests over 200K input tokens go through. Wherever `supports1m` is set or the model is marked as 1M in the gateway's model list, also confirm that the `anthropic-beta` header carries `context-1m-2025-08-07`.